Choosing among Claude models means weighing speed against output quality, with the right balance set by the specific requirements at hand. That was the advice captured in the evaluation of the July 2, 2024 Claude Cookbook guide on retrieval augmented generation. On the speed side of the comparison, the model identified at that time as having the fastest comparative latency was Claude 3 Haiku.